**Query, access and add tools for business data in Claude**

Three tool names that mention queries are `construct_query`, `analyze_query_performance` and `compare_model_to_query`. Two that mention access are `configure_form_access` and `configure_interface_access`. Another two begin with "add": `add_interface_asset` and `add_resources_to_workspace`. Rounding out the group are `apply_source_replacement` and `close_form`. These nine tools sit alongside creation and deletion tools in the tool list of the Millentic connector, found in the Claude marketplace.